Every month, a clinic operations manager spends an afternoon summarizing appointment no-shows. She would like Claude to take over the number crunching but has no idea whether to trust what comes back.

The method that fits is the delegation diligence loop, taught in Claude Academy's Claude 101 course through a video from Anthropic's AI Fluency for nonprofits course. It builds confidence in an AI's data analysis by testing the AI on data you already analyzed yourself. Delegation means deciding which work goes to the AI. Diligence here means checking what the AI can actually do. The two form a loop because what you learn from checking can change what you delegate in the future.

She gives Claude last month's raw data, asks for the same summary she produced by hand, and compares the two. What matches and what doesn't tells her what to delegate next month.